An enterprise seller has been talking to one enthusiastic engineer at a bank for weeks. The deal isn't moving, and she asks Claude who else at the bank she should be talking to.

This question triggers the buying-committee workflow in the account-research skill of the Common Room plugin, published in Anthropic's knowledge-work-plugins repository. It has five steps:

1. List the known contacts at the account with commonroom_list_objects, filtered by the organization, including title, Spark persona, scores and recent activity.
2. Map those contacts to buying roles.
3. Name the gaps against the roles the deal needs.
4. Find candidates for each gap.
5. Save the candidates the user chooses.

The order starts from people already in Common Room, so the seller first sees whom she has, then who is missing, then who could fill each empty role.